**Worked example: sorting a model shortlist for Microsoft Foundry (hosted on Azure)**

A support-bot team runs Claude through Microsoft Foundry (hosted on Azure) and writes its own retry for refused Messages API requests. It wants fallback credit, a beta feature in which a refusal returns a token and a retry on another model that sends the token is billed as if the conversation had been on that model from the start. The team's shortlist has six models, and each one is checked against both Foundry offerings.

| Shortlisted model | Hosted on Azure | Hosted on Anthropic |
| --- | --- | --- |
| Claude Fable 5.2 | Not listed | Listed |
| Claude Mythos 5.1 | Not listed | Listed |
| Claude Opus 5.6 | Not listed | Listed |
| Claude Opus 5.5 | Listed | Listed |
| Claude Sonnet 5.6 | Listed | Listed |
| Claude Sonnet 5.5 | Listed | Listed |

Three of the six drop out. The Azure-hosted list has exactly four entries, all in beta on the Messages API: Claude Opus 5.5, Claude Opus 5, Claude Sonnet 5.6 and Claude Sonnet 5.5. The shortlist missed Claude Opus 5, which the team can add. The version numbers are uneven across families: Sonnet reaches 5.6 on Azure hosting, while Opus stops at 5.5. No Fable or Mythos model of any version appears there, although the Anthropic-hosted offering includes both families.

The header takes less work. Microsoft Foundry has the same four options as the Claude API: `fallback-credit-2026-07-01`, `server-side-fallback-2026-07-01`, `fallback-credit-2026-06-01` and `server-side-fallback-2026-06-01`. The team picks `fallback-credit-2026-07-01`, sends it on the first request and on the retry, and puts the refusal's `fallback_credit_token` on the retry.